**Q: What's the "hard routing guardrail" in the Zoom Video SDK skill?**

It is a short set of rules marked "Read First" in `build-zoom-video-sdk-app`, a skill in the partner-built Zoom plugin of Anthropic's knowledge-work-plugins repository. One rule tells Claude that when a user asks for custom real-time video app behavior, such as joining by topic or session, custom rendering, or attaching and detaching video, the request should be routed to the Zoom Video SDK. Another rule forbids switching to REST meeting endpoints for Video SDK join flows. Someone asking Claude to join a session by topic and render video in their own layout should get Video SDK guidance, with no detour through the meeting REST endpoints.